# Decision Guide: Which MCP Feature or Extension Fits the Need?

In the Model Context Protocol (MCP), version 2026-07-28, servers are services that provide context and capabilities, and clients are the connectors inside an LLM application. Match your need to one of the options below.

## Core features

| Need | Feature | Offered by |
|---|---|---|
| Supply context and data for the user or the AI model to use | Resources | Server |
| Give users templated messages and workflows | Prompts | Server |
| Give the AI model functions to execute | Tools | Server |
| Let a server request additional information from the user | Elicitation | Client |

A server offers any of its three features. Elicitation runs in the other direction: a client may offer it to servers.

## Extensions

| Need | Extension |
|---|---|
| Run a long operation asynchronously, with polling, mid-flight input and durable handles | Tasks |
| Deliver rich, structured instructions for agent workflows, discovered and consumed through MCP | Skills over MCP |
| Render interactive UI elements, such as charts, forms and video players, inline within a conversation | MCP Apps |

## The condition attached to every extension

Extensions sit beyond the core protocol and add modular, specialized or experimental functionality. They are optional and always opt-in, and both the client and the server have to support them explicitly. Support is negotiated through capabilities: a client declares them on each request, and a server declares them in its `server/discover` result. Before choosing Tasks, Skills over MCP or MCP Apps, confirm that both sides of the connection support it.